An IT manager at a furniture distributor is filling in the change calendar for the coming quarters. His account teams use Claude Desktop to work with Salesforce records every day, and he wants to know whether that connection has an expiry date he must plan around.

It does if the company is on Salesforce's beta hosted MCP server, the one whose URL ends in `headless-360` in Claude Desktop's managed MCP server entry. Salesforce retires that server on March 8, 2027, so the move to the current server belongs on the calendar before that date.

The work involves three groups. A Salesforce admin prepares the org again and gets a new Consumer Key. The Claude Desktop admin updates the marketplace entry and the MCP server entry. Each user then installs and connects the new Salesforce plugin, because the beta's plugin stops working once the entries change.